Jonas exports his company's cloud-run Claude sessions and always gets exactly 100, though he knows there are more. He has considered saving the odd-looking string at the end of the response and decoding it.

That string is for paging. The Compliance API's List remote sessions response, which covers Cowork sessions in Anthropic-managed cloud environments, holds a `data` array of sessions and a `next_page` token. A page has at most `limit` sessions (default 100, maximum 500). Jonas passes the token back as the `page` query parameter:

```bash
curl -G https://api.anthropic.com/v1/compliance/apps/sessions/remote \
    --data-urlencode "page=$NEXT_PAGE" \
    -H 'anthropic-version: 2026-10-21' \
    -H "Authorization: Bearer $ANTHROPIC_COMPLIANCE_API_KEY"
```

He repeats this until `next_page` is null, which means that no rows exist after the current page. Pagination is forward-only. The token is opaque and should not be parsed or stored long-term, because its format may change without notice.